The wait tool is the entry in a Claude Messages API `tools` array that Claude's wait calls refer to when async tools are in use. Its declaration has three fields: `type`, `name` and `max_wait_seconds`. Anthropic's async tool loop tutorial places it last in the array and uses a value of 600. In Python:

```python
MAX_WAIT_SECONDS = 600

{"type": "wait_20261101", "name": "wait", "max_wait_seconds": MAX_WAIT_SECONDS}
```